**Thinking as a consumer of the context window**

Thinking on Claude Platform counts against the context window, and defined rules describe how it is counted. A related matter is what happens to earlier thinking blocks, the blocks of thinking content from previous responses in a conversation. Claude models do not all keep the same ones. Any estimate of context use for a Claude API conversation with thinking has to include the thinking itself and has to use the retention behavior of the specific model being called.